**Finding the bug bounty rules from the k12-teacher-skills repository**

A researcher who wants to know the rules of Anthropic's bug bounty should look at https://hackerone.com/anthropic, which is Anthropic's program page on HackerOne. The SECURITY.md file of anthropics/k12-teacher-skills, a GitHub repository that Anthropic maintains for the agent skills included with Claude for Teachers, points readers there. It names that page as the place that defines the Bug Bounty Program Guidelines.